Claude Models on Google Cloud (Anthropic managed) is the one Google Cloud or Microsoft option that Access Transparency covers. When Anthropic personnel view covered content there, `anthropic_access` events arrive in the Compliance API, and you read them with Google Cloud credentials. Claude Models on Google Cloud (Google managed) is partner-operated and not covered, so its customers refer to that platform's transparency controls. On Microsoft Foundry, Access Transparency is not available.